**The full URL and the bare ID of a customer organization**

The organization behind an agent shows up twice in the JWT that Anthropic sends to an authorization server, once as a full URL and once as a bare ID. In Claude Managed Agents, that JWT is the workload authorization grant (beta). A sample URL is `https://identity.anthropic.com/issuers/iss_abcdefghijklmnopqrstuv`, and its final piece is an opaque ID. Both values come from Anthropic, not from the customer or your metadata. The URL is the `iss` claim, and the ID alone is the `tenant` claim.